Mei joins a spend export to her company's list of claude.ai accounts, and not one row matches. One row has no ID at all, so she suspects a broken export.

Nothing is broken. When the beta cost endpoint of the Usage and Cost Analytics API (Claude Enterprise plans) is grouped by `claude_tag_user_id`, each row identifies a person by `group.claude_tag_user_id`. That value is a Slack user ID, shaped like `U0123ABCDEF`. It is not a claude.ai user ID, so Mei needs to join it against Slack IDs instead.

The empty value is also expected. A null `group.claude_tag_user_id` marks spend from Claude Tag, Claude's work in Slack, that has no attributed user, such as a scheduled routine whose creator can't be identified. Her script should handle null as a valid value rather than treating it as an error.